`display_width_px`, `display_height_px` and `display_number` are display parameters that belong to earlier versions of Claude's computer use tool. On a `computer_toolset_20260801` entry, any one of them makes the Claude API return an `invalid_request_error`. The toolset has no use for them because Claude's coordinates are always expressed in the pixel space of the screenshots that your application returns. When migrating an older tool definition, delete all three.

```json
{ "type": "computer_toolset_20260801" }
```